**My script runs Claude Code with `-p` and looks for `server_error` to catch AWS credential-loading failures. After upgrading, it no longer matches. What changed?**

The code is different now. In non-interactive mode with `-p`, and in the Agent SDK as well, a failure to load AWS or Google Cloud credentials carries the structured error code `cloud_credential_error`. The `server_error` value you were matching comes from versions before v2.1.267, which reported either `server_error` or `unknown` for this failure.

The visible text changed in that version too. Earlier releases printed only the detail after `API Error:`, whereas the message now starts with `API Error: Could not load AWS credentials` or `API Error: Could not load Google Cloud credentials`.